The 10x Genomics integration in Claude is accessible to any user who has a 10x Cloud Analysis account, and that account can be created for free. The integration is a desktop extension for single cell and spatial genomics analysis in the Claude Desktop App. In a Team or Enterprise organization that restricts extensions with the Desktop Extension Allowlist, an Organization Owner also has to add the extension for the team.